Someone building a genealogy assistant notices that no search plan survives the first record. A census entry may reveal a different surname spelling, which changes whether the next lookup belongs in ship manifests or parish registers. The developer wants Claude to stop and weigh each finding before choosing another search.

The Claude API calls this interleaved thinking: Claude thinks between tool calls and reasons about each tool result ahead of its next step.

How it is switched on depends on the thinking mode. Adaptive thinking, such as `thinking: {"type": "adaptive"}` on Claude Opus 5.6, interleaves automatically. Manual extended thinking needs the `interleaved-thinking-2025-05-14` beta header, which works on Claude Sonnet 4.6 (deprecated there), Claude Opus 4.5, Claude Sonnet 4.5 and Claude Haiku 4.5. Throughout the loop, the last assistant message's `thinking` blocks must be sent back.